Rafael keeps a log of every shell command run in his Claude Code sessions to debug a flaky build. Comparing it with his terminal activity, he finds a gap: the git commands that his pull-request skill runs while loading never show up.

His logger is attached to `PreToolUse`, the hook event for tool calls inside the agentic loop. `PreToolUse` hooks don't fire for injected commands, the shell commands written in a skill as `` !`<command>` `` that run while the skill loads.

The fix is to add the same script to the `PreSkillShellCommand` event, which runs before each injected command and requires Claude Code v2.1.332 or later. The same applies to a script that blocks commands instead of logging them. Rafael should keep the script on both events: in auto mode, a command that would need approval doesn't run during loading, and Claude can run it afterward as a tool call, which fires `PreToolUse`.